**Fetching every chat project row**

An organization with many Claude chat projects gets 100 rows per response by default, and can ask for anywhere from 1 to 1000. To collect the rest, a client copies the opaque cursor out of each response, sends it with the next request, and stops once the cursor comes back null. On the Claude API's beta Get Chat Project Usage endpoint, which Claude Enterprise organizations call with a `read:analytics` key, the page size is `limit`, the returned cursor is `next_page`, and it is sent back as `page`.

```
GET /v1/organizations/analytics/apps/chat/projects?limit=250
GET /v1/organizations/analytics/apps/chat/projects?limit=250&page={next_page}
```